Volunteers at a community radio station keep adding requests to a playlist-planning agent. Once the agent has spent its allowance, the station's queue retries each request in a loop and collects 400 errors.

Retrying does not help while the cap stands. A Claude Managed Agents (beta) session at or over its budget, a hard ceiling on spend at public list rates, refuses new work. A `user.message`, or any other event that would start work, is rejected with a 400 error that names the accepted events. Four events get through, all meant for settling work already in progress: `user.tool_confirmation`, `user.tool_result`, `user.custom_tool_result` and `user.interrupt`. The queue should hold new requests when the session goes idle with `budget_reached`. A session update then raises `max_list_cost` above the consumed list cost or removes the budget, which is permanent for that session, and the held messages can be sent after that.